An online shop's support bot has several tools, and its developer is writing the dispatcher that routes Claude's requests. Claude will now also keep files between conversations, and the dispatcher needs to recognize those requests and know what they contain.

Calls to Claude Platform's memory tool arrive as `tool_use` blocks whose `name` is `memory`. For a `view` call, the `input` object carries a `command` and a `path`. This one asks for a directory listing:

```json
{
  "type": "tool_use",
  "id": "toolu_01C4D5E6F7G8H9I0J1K2L3M4",
  "name": "memory",
  "input": {
    "command": "view",
    "path": "/memories"
  }
}
```

Reading a file uses the same command with a file path: `{"command": "view", "path": "/memories/customer_service_guidelines.xml"}`. The dispatcher can therefore route on the name `memory`, and the handler determines whether the path is a directory or a file. The application runs the operation and replies with a `tool_result`. All Claude 4 and later models support the tool.